Stable release status and eligibility for zero data retention, or ZDR, both describe the Claude Platform feature that measures a message's input tokens in advance of sending it. The ZDR eligibility comes with an exception to keep in view, namely that Covered Models are subject to restrictions. This feature is token counting, and its Claude API method is `messages/count_tokens`.